AI applications need an easy way to access the Model Context Protocol (MCP) servers that community members build, and one central repository is meant to provide it. That repository is the official MCP Registry, found at https://registry.modelcontextprotocol.io/. Developers who build on it should allow for its preview status: until general availability, its data may be reset and changes may break existing usage. The place to report problems is the GitHub issue tracker at github.com/modelcontextprotocol/registry/issues.